Halfway through an automated comparison of hotel listings, a travel agency's developer, Amara, has lost track of which pages are open. Her integration uses the browser tools of the Claude beta Messages API, and she needs an inventory of the open pages before anything gets closed.

The `list_tabs` tool in the `browser` toolset provides exactly that. It lists every open tab and gives three things for each one: its tab_id, its title and its URL. The tool's input type is `BetaBrowserListTabsInput`, and a call to it appears as a `BetaBrowserListTabsToolUseBlock` with `name: "list_tabs"` and `toolset_name: "browser"`.

The tab_id is the value that other browser tools accept. `close_tab` takes a `tab_id` naming the tab to close, and `read_console` takes an optional `tab_id` naming the tab to act on.